`model`, a required agent field in Claude Managed Agents (beta), selects the Claude model that powers the agent. It accepts two shapes. The first is a plain model ID string, `"claude-opus-5-6"` for example. The second is an object that carries the ID in `id` along with settings such as `speed`, `effort` and `inference_geo`:

```json
{"id": "claude-opus-5-6", "speed": "standard", "effort": "high", "inference_geo": "global"}
```